The `terraform apply` that creates a vocabulary-quiz agent for a tutoring site keeps ending in an API error, and its developer believes the Anthropic Terraform provider is at fault. She plans to paste her whole terminal history into a chat room and hope that someone recognizes the problem.

Reports about the provider, which is in beta, belong in its GitHub repository. She should open an issue at https://github.com/anthropics/terraform-provider-anthropic/issues.

The detail to quote is already on her screen. Whenever the API returns an error, the provider's output gives four items:

* the error's message
* the error's type
* the endpoint
* the request ID

The request ID is the item that the issue should include, so she copies it from the failed run into her report.